When the Claude API refuses a large image, check three possible causes. The image may exceed the API's request limits, past which a request fails with a validation error. It may be a screenshot or zoom image in a `tool_result` for the computer use or browser use toolset, where anything over the model's limits is rejected. Or its block may opt into the oversized-image error:

```json
{
  "type": "image",
  "source": { "type": "base64", "media_type": "image/png", "data": "..." },
  "transformations": { "oversized_image": "error" }
}
```

Outside these cases, an image larger than the model's limits gets the default treatment, automatic resizing.